Work on the Model Context Protocol (MCP) project becomes visible through a mention in release notes, a chance to speak at community events, an entry in a contributor list such as `MAINTAINERS.md`, and membership in GitHub teams that provide appropriate access. Badges on community platforms also count, but only if they are implemented. Together these are the recognition and visibility measures of the MCP Contributor Ladder, the Final proposal numbered SEP-2148 and dated 2026-01-15.